Claude for Teachers, Anthropic's free offering for US K-12 education, attaches different terms to its two account types. Educator accounts include FERPA-aligned terms. District accounts include school- or district-wide K-12 terms and a data privacy agreement. Anthropic groups these under the heading "Built with FERPA in mind," as part of its approach to protecting student data.